**I travel a lot and keep a personal Claude account next to my work one. When my employer's Enterprise IP restriction kicks in, do I lose both?**

Only access to your employer's organization is blocked. A user blocked by a Claude Enterprise IP allowlist, a beta feature, can still sign in and use a personal account or any other organization they belong to.

The work organization stays out of reach in the covered apps until you connect through a network on its list. That commonly affects remote setups: a phone on mobile data, home Wi-Fi, and a laptop that is off the VPN all remain blocked until their traffic goes through a listed network.